"Mined is not confirmed" is how the `onboarding` skill of Claude for Manufacturing treats values read out of a plant's documents. Such a value is shown with the label *inferred, from <file>* and never appears in a table of findings as if it were settled. It stays inferred until the user says yes to it in the step where it belongs, where the question takes the form *confirm or correct* and names the file. The production-day boundary is still asked directly in Step 4, whatever a shift calendar says.